**Case study: no public endpoint and no sidecar**

One team runs Python workers under SPIRE and wants Claude API access through Workload Identity Federation. Its SPIRE OIDC Discovery Provider is reachable only on an internal network, and the team prefers not to run the spiffe-helper sidecar. The two constraints have separate solutions.

**Getting keys to Anthropic.** An engineer runs `curl https://oidc-discovery.prod.example.com/keys` internally and registers the federation issuer with `"jwks": {"type": "inline", "keys": [...]}`, filled from the returned `keys` array. The internal address can serve as `issuer_url`, because in `inline` mode Anthropic merely compares it with the token's `iss` claim and never connects to it. Inline keys need an update whenever SPIRE rotates its signing keys, so the team configures the SPIRE Server BundlePublisher plugin `aws_s3` with `format = "jwks"`. (The `gcp_cloudstorage` and `k8s_configmap` plugins are the alternatives.) The plugin publishes the keys at each rotation. The team then updates the issuer through the Admin API, adding new keys before they are presented and removing superseded ones once their tokens expire, since stale inline keys remain trusted indefinitely.

**Getting the token to the SDK.** The workers fetch their JWT-SVID, the signed SPIFFE identity token, with py-spiffe:

```python
import os
import anthropic
from anthropic import WorkloadIdentityCredentials
from spiffe import JwtSource

AUDIENCE = "https://api.anthropic.com"
jwt_source = JwtSource()  # SPIRE Agent socket at SPIFFE_ENDPOINT_SOCKET


def fetch_jwt_svid() -> str:
    svid = jwt_source.fetch_svid(audience={AUDIENCE})  # a set of strings
    return svid.token


client = anthropic.Anthropic(
    credentials=WorkloadIdentityCredentials(
        identity_token_provider=fetch_jwt_svid,
        federation_rule_id=os.environ["ANTHROPIC_FEDERATION_RULE_ID"],
        organization_id=os.environ["ANTHROPIC_ORGANIZATION_ID"],
        service_account_id=os.environ["ANTHROPIC_SERVICE_ACCOUNT_ID"],
        workspace_id=os.environ.get("ANTHROPIC_WORKSPACE_ID"),
    ),
)

message = client.messages.create(
    model="claude-opus-5-6",
    max_tokens=1024,
    messages=[{"role": "user", "content": "Hello, Claude"}],
)
```

`ANTHROPIC_FEDERATION_RULE_ID` holds the `fdrl_...` ID of the federation rule that matches the workers' SPIFFE ID.